**Knowing when the agent starts thinking in a Bedrock thread**

An app that wants to show a "thinking" indicator while following a Claude Managed Agents (beta) session thread on Amazon Bedrock needs a signal at the moment extended thinking begins. The Stream Session Thread Events endpoint can send that signal as a best-effort, start-only preview, and the preview ends when the `agent.thinking` event arrives. The client requests it by including the value `agent.thinking` in the `event_deltas[]` query parameter.